A team lead wants the review page for her group's onboarding README to open with feedback already in it, so that she can start accepting and declining items right away. The document-critique template in the playground plugin, part of Anthropic's claude-plugins-official GitHub repository, gives three steps for pre-populating a critique playground for a specific document. The first is to read the document content. The second is to analyze it and generate suggestions, each with specific line references, clear and actionable suggestion text, and a category tag (clarity, completeness, performance, accessibility or ux). The third is to embed both the document content and the suggestions array in the HTML. That last step fits the plugin's definition of a playground as a self-contained single HTML file: the README text and its feedback travel inside the page itself.